**After setting `inference_geo: "us"` on the Claude API, which lines of my bill go up by 1.1x?**

All of the token lines. On Claude 4.6 and later models, the multiplier for US-only inference covers input tokens, output tokens, prompt cache writes and prompt cache reads. On Claude Sonnet 5.6, per million tokens, input goes from $2 to $2.20, output from $10 to $11, a 5-minute cache write from $2.50 to $2.75, and a cache read from $0.10 to $0.11.

Claude Haiku 5.5 charges higher rates for prompts over 100,000 tokens, and the 1.1x multiplier applies to those higher rates as well. Global routing, the default, uses standard pricing.